**What `event_deltas[]` does on a subagent's thread stream**

`event_deltas[]` opts a Claude Managed Agents (beta) stream connection into previews of text while the model is still generating it. Both the session-level stream and each session thread's stream, at `/v1/sessions/{session_id}/threads/{thread_id}/stream`, accept the parameter. Previews cover only the thread that the connection is reading. As a result, a child thread's previews never appear on the session-level stream, and previewing a subagent means opening that subagent's own thread stream with the parameter.